Firmware engineers at a drone maker keep their review conventions in the same GitHub repository as the code. They also want every agent run to know how to produce PDF reports, whichever repository is involved.

In Claude Managed Agents both needs are met by skills, which are reusable, filesystem-based packages of expertise. Skills reach an agent in two ways.

The first is attachment through the agent's `skills` array, part of the agent definition. PDF handling goes there:

```json
{ "type": "anthropic", "skill_id": "pdf" }
```

The second is loading from a GitHub repository mounted on the session with the `github_repository` resource. The repository's root `.claude/skills` directory is scanned at session start. The conventions go in `.claude/skills/<skill-name>/`, one directory level deep, with a `SKILL.md`. A bare `.claude/skills/SKILL.md` or anything nested deeper is not discoverable.